An agent proxy rule decides what happens to a session's matching outbound requests, and it can also change the requests that it allows. The Claude Compliance API labels those changes "inject_credential", "route_to", "set_header", "strip_header" or "unspecified". The labels that apply to a rule are collected, with no kind repeated, in the optional `mutation_kinds` array. That array is part of both `ccr_agent_proxy_rule_created` and `ccr_agent_proxy_rule_updated`, two activity types returned by `GET /v1/compliance/activities`.